**Q: Where does the time usually go in a Claude API call? My task needs hard reasoning, but the answer is only a few fields.**

Output is usually where the time goes, according to the Claude Cookbook on latency optimization, so the general advice is to ask for less of it. A shorter answer often means shorter thinking as well, which saves more time. Your case calls for care, because you want the reasoning to stay deep. When a task needs deep reasoning but only a brief answer, use structured outputs to keep the response brief, and set the effort level separately so that reasoning depth is controlled on its own.